**If our state file got out, would we have exposed key material or collector credentials?**

*We manage encryption keys and OpenTelemetry destinations for our Anthropic organization with Terraform, and I'd like to know the worst case.*

State for the organization resources of the Anthropic Terraform provider (beta) holds no secrets. For encryption keys, what it records is the keys' identifiers. For OpenTelemetry destinations, it records the endpoint URLs and the names of the headers. A reader would thus learn which keys you reference, where your telemetry goes and which headers are set, all in plain text. The same file can reveal more about the organization if it also covers workspaces, service accounts or federation issuers and rules, since it shows which people and which service accounts can act there.